**Q: A friend and I compared the model choices in our Claude Duet settings, and the lists don't match. I'm guessing that's because we have different plans. Am I right?**

Yes, the plan is one of the two things that decide it. Anthropic's Claude changelog stated on December 21, 2026 that the models you see when choosing a model for Claude Duet depend on your plan and on your organization's settings. Two people can therefore see different lists because their plans differ or because their organization settings differ. The model choice itself is made in Settings and is available on Pro, Max, and Ultra plans, and on Team plans when the organization's settings allow it.